**Exercise: four log lines, one error code**

A gateway forwards Messages API requests that use message threads (beta, header `message-threads-2026-08-12`), where the Claude API stores the conversation and the client sends only new messages. It logs the `details` object found inside `error` in each 400 response. Explain each line and choose a response.

```json
{"error_code": "thread_unsupported_request", "unsupported": ["cache_control"]}
{"error_code": "thread_unsupported_request", "unsupported": ["inference_hooks"]}
{"error_code": "thread_unsupported_request", "unsupported": ["fallbacks"]}
{"error_code": "thread_unsupported_request"}
```

**Line 1.** The request had too many prompt caching breakpoints. With `thread` set, the ceiling is 4 `cache_control` blocks. The accompanying message reads, for instance, "thread: a maximum of 4 blocks with cache_control may be provided when `thread` is set. Found 5." Remove the surplus breakpoints.

**Line 2.** The cause is an organization setting: Inference hooks are turned on, and threads don't support such organizations. Editing the body won't help, so send the full conversation without `thread`. The value `hipaa` means the same for organizations with HIPAA readiness enabled.

**Line 3.** The request sets `fallbacks`, and this organization can't use `fallbacks` with threads. Drop the field or drop `thread`.

**Line 4.** `unsupported` is not always present. Remove the unsupported feature if you can identify it; otherwise send the full conversation without `thread`.

**Follow-up questions.**

*After fixing line 1, the request fails again with another value. Why?* Each error names a single condition, even when the request meets several.

*A value appears that the gateway has never seen.* The API can add values. Resend the full conversation without `thread`.

*A 400 arrives with no `error_code`.* That is possible. A continue request that omits `previous_message_id`, or that includes `system` or `tools`, fails this way.